The same Messages API request, sent with no `thinking` parameter, behaves differently from one Claude model to the next. On Claude Sonnet 4.6 (`claude-sonnet-4-6`) it produces no thinking, since that model thinks only when asked through `thinking`; such models are called off by default. On Claude Sonnet 5 (`claude-sonnet-5`) it runs adaptive thinking, where Claude chooses when and how much to think, because omission selects that mode; this group is on by default. On Claude Sonnet 5.6 (`claude-sonnet-5-6`) adaptive thinking also runs, and it cannot be switched off at all, which places the model in the always-on group.